A senior developer is happy to let an agent work freely on his own code, but he hesitates when its output will land in front of colleagues in another group. He wants to know where others draw that line.

Kai Zhou, staff software engineer at Nuro, draws it at work that touches other teams. For his own code he relies on auto mode in Claude Code, where a classifier evaluates each action in place of an approval prompt. "I use auto mode for 100 percent of my coding work. Most of the time, I open three or four sessions running auto mode in parallel and just check in when I need to," he said in Anthropic's August 7, 2026 article.

When Claude Code reviews a Pull Request on his behalf, however, Zhou switches back to interactive mode and reviews each one before it goes out.